The code `slack_channel_set_up_settings_refused` arrives with status `400` when the Claude Tag API (beta, Claude Enterprise organizations only) rejects a setting while setting up a Slack channel. Its message follows this pattern, where braces mark the parts that vary:

```text
settings.{setting}: {reason}
```

The channel remains set up, but nothing is stored for it. After correcting the named setting, either change the channel's settings or send the setup request a second time.